Priya runs engineering at a small software company. Her product needs a login system, single sign-on for larger customers, role-based permissions and a record of who did what. Her team has chosen WorkOS for this, and she wants Claude to have guidance on it while her developers build.

The Claude marketplace lists a plugin called WorkOS that fits her case. It provides WorkOS integration skills for AuthKit, SSO, Directory Sync, RBAC, Vault, Audit Logs, migrations, and API references. That list matches several of her needs directly: SSO is single sign-on, RBAC is role-based access control, and Audit Logs concerns the activity record. Migrations and API references are covered as well.

To get it, Priya opens the WorkOS plugin's listing in the Claude marketplace and uses the "Add to Claude" link, which opens in a new tab.